**`isError: true` in MCP programmatic tool calling**

`isError: true` marks a Model Context Protocol (MCP) tool error, which arrives as a successful response rather than as a transport failure. In programmatic tool calling (code mode), the host generates wrapper functions for tools, and those wrappers should turn `isError: true` into a thrown exception. Model-authored code can then use `try`/`catch`, as in this TypeScript example with a generated ticketing function:

```typescript
try {
  await ticketing_createIssue({ title: "Error: timeout", priority: "high" });
} catch (err) {
  console.log(`Ticket creation failed: ${err}`);
}
```